**Lecture excerpt: what happens before Claude writes its first token**

"Picture the twentieth call of a conversation on the Claude API. Time to first token, or TTFT, is the wait until output starts to arrive, and two separate pieces of work sit inside it.

"First comes delivery. Unless you use a message thread, your client uploads the whole conversation on every call, and the API handles all of it again before the model begins. Second comes processing: the model has to work through the prompt.

"Prompt caching attacks the second piece. The prefix is the unchanged opening part of the prompt, and a call that reads it from the cache skips reprocessing it, so TTFT falls on each call that gets such a read. How far it falls depends on how much of the prompt is cached. With a long prompt the gain can be large.

"Someone asked whether a big drop in the bill means the application became faster. It need not. On a short prompt the time saved can be too small to measure even while the cost saving is large. If your timings stay where they were, caching is not a latency lever for that workload, and whether you keep it is a decision about cost.

"Caching leaves delivery untouched, since a fully cached conversation is still uploaded in full. A message thread addresses that piece: each call after the conversation's first sends only its new messages. The model still reads the whole conversation, and the thread caches nothing, so when you test a thread, test it on top of caching."